Teams that want to deploy AI agents securely can find an implementation workflow for doing so in a guide from Anthropic. Three other subjects sit alongside it: a tiered framework for establishing secure foundational capabilities, trending threats paired with practical mitigation strategies, and defensive operations run at the speed that autonomous threats demand. These four topics make up the stated coverage of "Zero Trust for AI agents."